`AsIChatClient` accepts the model ID as a plain string, for example `"claude-opus-5-6"`. In the Anthropic C# SDK it is called on an `AnthropicClient` to expose that client through `IChatClient`, the interface from `Microsoft.Extensions.AI.Abstractions`. The pipeline continues with `AsBuilder()`, `UseFunctionInvocation()` and `Build()`, and the code uses the namespaces `Anthropic` and `Microsoft.Extensions.AI`:

```csharp
using Anthropic;
using Microsoft.Extensions.AI;

AnthropicClient client = new();

IChatClient chatClient = client.AsIChatClient("claude-opus-5-6")
    .AsBuilder()
    .UseFunctionInvocation()
    .Build();
```